**What does `ant auth print-credentials --env` actually emit? I want to know before feeding it to my shell.**

It prints plain `KEY=value` lines in `.env` format. The Anthropic CLI (`ant`) defines `ANTHROPIC_AUTH_TOKEN`, which holds your profile's OAuth token, and adds `ANTHROPIC_BASE_URL` if the profile has a base URL.

The lines carry no `export`, so evaluating them alone isn't enough for child processes to see the values. Turn on auto-export around the `eval`:

```sh
set -a; eval "$(ant auth print-credentials --env)"; set +a
python my_script.py
```

Here `set -a` exports the variables as they are assigned, and `set +a` switches that behavior off again. The SDK inside `my_script.py` then picks up `ANTHROPIC_AUTH_TOKEN` for its Claude API calls. Unset `ANTHROPIC_API_KEY` first, since a set key wins over the token.